A game studio's developer has started storing her long world-building prompt so that Claude can reuse it on later turns. Her cost script charges the stored tokens at the ordinary input rate, and she suspects that it underestimates.

With prompt caching on the Claude API, writing tokens to the cache costs more than plain input. The Claude Cookbook notebook "Cost Optimization on the Claude API", in its August 9, 2026 price snapshot, prices 5-minute cache writes at 1.25 times the model's input token price and 1-hour cache writes at 2.00 times. In Python, with `w5m` and `w1h` as the token counts for each duration:

```python
write_cost = (w5m * in_price * 1.25 + w1h * in_price * 2.00) / 1_000_000
```

For `claude-opus-5` at $5.00 per million input tokens, that works out to $6.25 and $10.00 per million written tokens. These multipliers are hardcoded and subject to change.